**Q: The PDF of the TRES balance validation report has the same status filter buttons as the HTML one, right?**

A: No. The `tres-asset-balance-validation` skill in the TRES Finance plugin for Claude Code renders its TRES-versus-DeBank discrepancy report as HTML and as PDF, but the filter bar appears only in the HTML version. There it offers seven buttons for filtering by status: All, Match, Minor, Major, Missing, Untracked and Position. To look at only the Major discrepancies (a delta above 10%), for instance, open the HTML file and use the Major button. The PDF still carries the other parts of the report: the summary cards, the per-wallet cards, the skipped wallets list and the Notes & Caveats section.